**Decision guide: which identity or credential does a program need for Claude?**

The answer depends on where Claude is being used and on whether the program calls Claude or administers the organization.

**The program calls Claude from a Claude Console organization.** A Console organization is the kind meant for building on the Claude API. A Developer API key calls Claude, in one workspace or across several.

**The program should act as itself and not as a person.** Console organizations offer service accounts for this. A service account is an identity that belongs to software. Code takes on that identity in either of two ways: through a service account key, or through Workload Identity Federation.

**The program manages a Claude Console organization.** Use a Console Admin API key, whose reach is the whole organization. Someone who is an admin has to create it, since no other role can.

**The program manages a Claude Enterprise organization.** An Enterprise organization is the kind for using Claude apps such as claude.ai. The matching credential is an Enterprise Admin API key. It carries scopes, and it manages the organization through those APIs that the scopes cover, so check them against the APIs the program will use.

**Claude is used on a cloud platform.** Here the cloud account's own access controls settle who can use Claude. Identity and access management (IAM) is the typical example, and the cloud account is the place to grant or review access.